Lusha is a plugin listed in the Claude marketplace at claude.com/marketplace/plugins/lusha. Its listing sums up the plugin's job as prospecting, enriching and building call-ready lead lists with Lusha's B2B (business-to-business) intelligence platform. Three resources are named for that work: verified phone numbers, company signals and lookalike targeting, which means finding companies or contacts that resemble a set of references.